Every so often, a tabletop-miniatures shop's script loses the start of a reply from its painting-guide agent. The developer already opens the listener before asking anything, with the question on the very next line, so the gaps look random.

Starting `ant beta:sessions:events stream` is different from being connected. This `ant` CLI command prints nothing when it connects to a Managed Agents session, and it carries only events emitted after the stream opens. An event sent too soon can therefore still be missed. The interactive session loop (`ant` 2.14.1 or later, plus `jq`) puts `sleep 1` between the two commands so that the connection can establish:

```sh
exec {stream}< <(ant beta:sessions:events stream --session-id "$SID" --format jsonl)
sleep 1
ant beta:sessions:events send --session-id "$SID" \
  --event '{type: user.message, content: [{type: text, text: "List primer colors"}]}'
```

`$SID` is the session's ID.